The built-in Microsoft 365 connector in third-party (3P) deployments of Claude Desktop gained SharePoint lists and HTML pages in v19.9903.0 (2026-12-10). They are available where the `scope` setting allows them. By default, Claude asks before it changes or publishes anything. An administrator turns both additions off by setting `sharepoint_get_lists` to `blocked` in `toolPolicy`.